Support staff at an AI gateway company get a ticket from a customer who says something is wrong with their Claude access. The on-call developer can't tell whether it's a gateway bug or an action that Anthropic took against that customer.

The gateway already has user profiles, the Claude Platform feature (at `/v1/user_profiles`) that tells Anthropic which end customer each API request is for. Since October 21, 2026, profiles include two fields, `enforcement_status` and `enforcement_actions`. They show whether Anthropic has restricted or banned that end customer, so the developer checks them on this customer's profile.

For a view across all customers, the developer lists profiles with the `enforcement_status[]` filter. That finds the profiles with an open restriction or ban, which the gateway can display in its support console.